After superseding a brake part number, a bicycle manufacturer wants every Claude conversation that mentions the old one. A pull request for the search adds a cleanup step that skips whatever sits inside system-looking tags, on the theory that employees never wrote it.

The reviewer should reject that step. In any remote session transcript from the Compliance API (cloud sessions and Claude Tag sessions of Claude Enterprise organizations), Anthropic's servers can add text for Claude to a `user` message. The transcript leaves out some of that text and doesn't always mark the rest, so added text cannot be cleanly separated.

In Claude Tag and the new projects experience, some added text sits between `<system-note>` or `<session-context nonce="...">` tags. People can type those tags themselves, so an employee's mention of the part could be inside them. The search should cover the full `text` value, including everything between the tags.